**Checking a VM before installing a tunnel**

Suppose a VM's firewall allows only outbound 443 TCP. It can reach `api.anthropic.com`, but it falls short, since the tunnel edge needs 7844 open for TCP and UDP as well. The VM also has to reach one or more running MCP servers at the addresses it will put under `routes`, and it needs Docker with Docker Compose, plus `openssl` 1.1.1 or newer if provisioning manually. Together these are the host requirements for the Docker Compose deployment of MCP tunnels, a Claude Platform research preview.